**How to Start and Stop Zoom Video SDK Live Transcription on Windows**

These steps follow the "Live Transcription" C++ example in the partner-built Zoom plugin of Anthropic's knowledge-work-plugins repository. Here `m_sdk` is an `IZoomVideoSDK*` and `m_helper` is an `IZoomVideoSDKLiveTranscriptionHelper*`.

1. **Confirm the prerequisites.** The session needs live transcription enabled, and you need a valid Zoom account that has the transcription feature.
2. **Get the helper.** Call `getLiveTranscriptionHelper()` and give up if the result is null.
3. **Ask whether starting is possible.** Check `canStartLiveTranscription()`.
4. **Start.** Call `startLiveTranscription()` and compare the result with `ZoomVideoSDKErrors_Success`.

```cpp
m_helper = m_sdk->getLiveTranscriptionHelper();
if (!m_helper) return false;
if (!m_helper->canStartLiveTranscription()) return false;

ZoomVideoSDKErrors err = m_helper->startLiveTranscription();
if (err == ZoomVideoSDKErrors_Success) return true;
return false;
```

5. **Let the status callback set your state.** The example keeps a boolean, `m_isTranscribing`, and leaves it untouched when the start call succeeds. The flag turns true only when the status callback delivers `ZoomVideoSDKLiveTranscription_Status_Start`. The example also handles `ZoomVideoSDKLiveTranscription_Status_Connecting`, for which it prints a message.
6. **Receive captions.** Starting is the first of three steps in the overall flow. Captions come in through `onLiveTranscriptionMsgInfoReceived()`, and the application then displays or processes the text.
7. **Stop.** Call the helper's `stopLiveTranscription()`. A successful stop sets the flag to false directly, and a `ZoomVideoSDKLiveTranscription_Status_Stop` status does the same.

```cpp
ZoomVideoSDKErrors err = m_helper->stopLiveTranscription();
if (err == ZoomVideoSDKErrors_Success) {
    m_isTranscribing = false;
    return true;
}
```